**The Blocked setting during the Microsoft 365 write tools rollout**

Blocked is a setting that can be saved for a single tool or for a whole connector in Claude. Anthropic's changelog says saved settings are kept when the Microsoft 365 connector's off-by-default write tools gradually turn on, starting December 9, for eligible Team and Enterprise organizations that first added the connector before November 9. A blocked tool therefore stays Blocked, and so does a blocked connector.